**Q: I thought the Chrome extension had its own allowance, but I hit my Claude limit much sooner after using it all afternoon. Are they connected?**

Yes, they share one allowance. Usage limits apply across interfaces, so what you do in Claude in Chrome counts against the same plan limits that cover Claude and Claude Code.

The extension also draws on that limit faster than chatting does. Browser interactions are more compute-intensive than regular chats with Claude, so expect Claude in Chrome to use more of your limit. Long-running workflows can add to this, since a task that continues for an extended period may consume more of your usage allocation.